By default, Inference hooks (Claude Enterprise) send no file frames, the messages that ask an AI security server for a verdict on a covered file. Getting them requires the beta **Check files** switch, and even then a file check doesn't cover every upload. Before disabling that switch, note what goes with it: the file size limit stops applying, and **Send file content** is turned off. That content switch doesn't come back when file checking resumes, so it has to be turned on again separately.